# How Claude reaches a team's context

A developer who uses Claude Code has the context Claude needs in one place, the codebase. Anthropic observed that Claude Code moved engineers from writing code line by line to describing ideas and reviewing what Claude built, and in the article "More ways to work with Claude: Sheets, Whiteboards, and Interactive Connectors" it said it wanted to bring that shift to every team. Other teams present a different problem, because their context sprawls across emails, apps and drives.

Claude reaches that material through connectors. These are built on the Model Context Protocol (MCP), the open standard that Anthropic introduced for connecting AI to the tools people use. According to the article, Claude Marketplace lists more than 9,000 connectors and plugins, a count that includes community-built ones.

Some plugins come with built-in skills. The article names plugins from Salesforce (beta), NetSuite and Workday (beta), with which sellers can prep for a call, accountants can analyze financial data, and HR teams can handle time off and expenses.

Connecting tools across an organization can be a one-time setup with Claude auto-connect, which was announced in beta on eligible Team and Enterprise plans. Once an app like Notion, Atlassian or Dropbox is set up, employees are connected to it the first time they use it in Claude, instead of connecting each one individually.

The method of connection does not widen access: Claude works within the user's existing permissions either way. Admins can also limit what each connector does, so Claude might be able to read Slack but not send messages on someone's behalf. On Enterprise plans, admins decide who can use which products and connectors, and they set granular spend limits for the organization.